**Full restart of Office after sideloading**

A full quit and reopen of Excel, Word or PowerPoint is required after sideloading a Claude Office add-in manifest, according to the debug command of Anthropic's claude-for-msft-365-install plugin. A backgrounded app won't re-read the registry or rescan the folder, so the admin first checks Task Manager on Windows or runs this on macOS:

```bash
pkill -f "Microsoft Excel"
```

After relaunch the add-in appears under Insert → My Add-ins, and Windows also shows it on the Home tab / Shared Folder group. The admin should then pin it.